A sales manager named Tomás asks Claude, "Which deals like this one did we win last year?" and gets nowhere, because Claude cannot see his team's pipeline. He starts copying opportunity records into the chat one at a time, which is slow and leaves most of the history out.

What's missing is a connection to his CRM, the system that stores the team's opportunities. Preparing for a sales deal with Claude requires connecting a CRM such as HubSpot or Salesforce. Once that link exists, Claude can search opportunities and pull deal data itself, which lets it find comparable deals and show what worked in similar situations. Tomás connects the CRM first, then describes his current deal and asks Claude for past opportunities that resemble it.